**"Use AI better" is too vague to act on**

An IT administrator wrote "be smarter with AI" on a sticky note a month ago, and nothing has happened since. She needs a resolution specific enough to carry out on the help-desk articles that she drafts with an assistant.

Claude Academy's AI Capabilities and Limitations course suggests four kinds of concrete change in its final exercise:

- a verification step
- a standing-context setup
- a checkpoint
- a habit of stating the goal and not just the format

The course asks learners to choose one task and one change for the current week and to put it in writing. The administrator might select the last option. Where she used to ask only for "five numbered steps", she would also say that the article should let a new employee connect a printer without calling her.